When an olympiad proof stalls, a useful starting point is the exact reason it stalled: either the gap that verifier agents identified, or, where no solver claimed to finish, the partial results the solvers did establish. One agent picks up from there with no time limit. It can check arithmetic modulo some number, enumerate small cases and confirm identities symbolically, but it cannot brute-force its way around or recurse without bound. The math-olympiad skill in Anthropic's claude-plugins-official repository calls this agent deep mode.